**Modeling a session in an application's own database**

An application that keeps its own record of Claude Managed Agents sessions needs a unique key, a display name, a state and two times. The unique key comes from `id` and the display name from `title`. The state has four possible values (`idle`, `running`, `rescheduling`, `terminated`) and is found in `status`. The times are ISO 8601 strings in `created_at` and `updated_at`. Up to 8 user-provided key-value pairs can sit in `metadata`. The object that carries all of this is the session object, whose `type` is always `"session"`.